**`enum` and `required` at work in `get_weather`**

`enum` restricts a parameter to fixed values, and `required` names the parameters that are mandatory. Both are JSON Schema keywords used in the `input_schema` of a Claude API tool. In this schema for a `get_weather` tool, `location` must be supplied, `unit` may be left out, and each property has its own `description`.

```json
{
  "type": "object",
  "properties": {
    "location": {
      "type": "string",
      "description": "The city and state, e.g. San Francisco, CA"
    },
    "unit": {
      "type": "string",
      "enum": ["celsius", "fahrenheit"],
      "description": "The unit of temperature, either 'celsius' or 'fahrenheit'"
    }
  },
  "required": ["location"]
}
```